**Q: From a design standpoint, why keep prompts on the MCP server at all? Who is responsible for what?**

The Model Context Protocol (MCP) prompt system splits the work cleanly in two. Prompt logic is defined on the server, which holds the prompt functions and generates each complete prompt with the client's argument values substituted in. Execution is handled by the client and Claude: the client retrieves the prompt and sends it on, and Claude makes any tool calls the request needs. This separation makes it easy to create sophisticated, multi-step workflows that users trigger with simple commands. In the example client from Claude Academy's course on Claude with Google Cloud's Vertex AI, the user types a forward slash, picks a prompt such as "format", and chooses its argument values.